On Marcus's game studio team, feature work merges into `develop`, and the repository's default branch only receives finished releases. When he starts a deep cloud review of his branch, the comparison is made against the default branch, which isn't where his work will land.

Claude Code's ultrareview, the cloud review started with `/code-review ultra`, compares the current branch against the repository's default branch unless it's given another base. Marcus names the base he wants after `ultra`:

```text
/code-review ultra develop
```

His branch is now compared against `develop`. With `ultra`, Claude Code reads a single word as a base branch or a pull request number. Longer text that names neither becomes a note attached to the review. Running ultrareview requires authentication with a claude.ai account, among other requirements.